Leads of Model Context Protocol (MCP) working groups and Facilitators of MCP interest groups share six duties. They schedule and run regular meetings, set agendas with participants and publish them in advance, and make sure meeting notes are published. They also keep the charter and other group documentation current, keep the member list and access list current in the access repository (https://github.com/modelcontextprotocol/access), and recruit and retain a broad membership across organizations and perspectives.